Sofia builds a scheduling product for dental offices and wants all traffic through one Anthropic Workspace tied to a single identity, with anything else turned away.

The `anthropic_workspace` resource in the Anthropic Terraform provider has an optional String argument for this, `user_profile_id`. It is the ID of a user profile to attach to the Workspace. Every inference request through the Workspace must then name this user profile, and the API rejects a request that names none or names a different one. Any code of Sofia's that calls through the Workspace has to name the profile.

The attachment is permanent. The user profile can't be replaced or removed later, and a Terraform plan that changes the value fails. The profile itself can't be deleted until every Workspace that has it is archived.